**Which domains do I allowlist for GitHub in srt?**

The GitHub recipe in the README of Anthropic Sandbox Runtime (`srt`), the tool that enforces filesystem and network restrictions on processes at the OS level, lists four entries in `network.allowedDomains` as the necessary endpoints: `github.com`, `*.github.com`, `lfs.github.com` and `api.github.com`. The same recipe sets `filesystem.allowWrite` to `["."]`, which makes the current directory writable, and leaves the deny lists empty. The complete configuration, which can go in `~/.srt-settings.json`, is:

```json
{
  "network": {
    "allowedDomains": [
      "github.com",
      "*.github.com",
      "lfs.github.com",
      "api.github.com"
    ],
    "deniedDomains": []
  },
  "filesystem": {
    "denyRead": [],
    "allowWrite": ["."],
    "denyWrite": []
  }
}
```